Before the semester opens, a family law professor has a free afternoon. He wants student drafts to follow his county's court rules and new students to learn from the clinic's own handbook.

That calls for the full path of the `cold-start-interview` skill in Anthropic's legal-clinic plugin, from the claude-for-legal GitHub repository. The skill offers it as a 15-minute setup, against 2 minutes for the quick path, which covers only practice areas, jurisdiction and supervision basics. Choosing full at the "Quick or full?" prompt adds six things:

- a record of the ethical preconditions
- supervision flag triggers
- document templates for each practice area, drawn from the clinic's filings
- handbook content, which feeds `/ramp`, the student onboarding command
- local court rules, which feed `/draft`
- semester dates

The court rules and handbook content are the two items that meet his goal.